**Timeline: one scheduled task from creation to deletion, as the Claude Compliance API sees it**

Priya works in a Claude Enterprise organization whose administrators read session transcripts through the Compliance API. A transcript is the sequence of user prompts, assistant responses, and tool calls and results in one conversation with Claude. These session endpoints are limited to Claude Enterprise, and some product coverage is in beta.

**Monday.** Priya creates a Cowork scheduled task that summarizes her notes each morning in the cloud. The Compliance API's Activity Feed shows nothing for the creation. Had she added a repository, a GitHub event trigger, or an API trigger in the scheduled task form, she would have made a Claude Code cloud scheduled task instead, and most of its runs would stay out of the remote session list.

**Tuesday and Wednesday.** The task runs twice. Both runs appear in the remote session list, and an export job saves their transcripts on Wednesday night.

**Thursday.** She edits the task in the morning, and it runs again. The edit leaves no record in the Activity Feed.

**Friday.** After one more run, Priya deletes the task. All four sessions that its runs started are deleted, with no recovery through the Compliance API. The Activity Feed records neither the task's deletion nor the loss of its sessions.

**Result.** The organization holds the two transcripts exported on Wednesday. The Thursday and Friday transcripts can no longer be retrieved through the API, because the next export had not yet happened.

Any user can delete a task at any moment, so transcripts that an organization must keep should be exported on a regular schedule. The gap between exports sets how many runs a deletion like Priya's can remove before a copy exists.